A project-management chatbot on Claude Opus 5.6 holds long conversations while using tools from a vendor's remote server. One afternoon the vendor released a new tool, and open chats hit a 400 on their next message although the bot's own code had not changed.

The bot relies on the MCP connector (beta), through which Claude calls tools on a remote MCP server from the Claude Messages API. On Claude Opus 5.6, Claude Sonnet 5.6, Claude Fable 5.2 and Claude Mythos 5.2, a change to a server's tools counts as an edit to the conversation history, so the next request can return a 400.

Multi-turn code should therefore pin the tool list. On the Claude API and Claude Models on Google Cloud (Anthropic managed), that means sending beta `mcp-client-2026-09-15` instead of `mcp-client-2025-11-20` on every request and passing each assistant message back unchanged, `mcp_tool_listing` blocks included.